**Claude Code asked whether to switch models automatically for flagged messages, and I dismissed the question. I assume that counts as "no" and I won't see it again?**

Dismissing it isn't recorded as an answer. Claude Code saves nothing in that case and asks again the next time a request flagged by a safety classifier would switch models.

The question may appear the first time a flagged request would move to a fallback model in an interactive session, and only if you haven't set `switchModelsOnFlag`. When you do answer, Claude Code stores your choice under that key in your user settings. Choosing to stay on the current model saves `false`, the same value as picking **Ask each time** for **Switch models when a message is flagged** in `/config`.